**Q: My planning meetings drag on forever because we open the backlog and everybody argues about order, and then we sign up for too much anyway. Any guidance on fixing that?**

Both problems are addressed in the sprint planning tips of the stakeholder-update skill, part of Anthropic's product-management plugin. The facilitator should arrive with a proposed priority order and not ask the team to prioritize from scratch. Overcommitment calls for pushback, since the skill holds that committing to less and delivering reliably is better. Two further tips concern the individual work items: each one needs a clear owner and clear acceptance criteria, and any item that is underscoped or has hidden complexity should be flagged.